Regional endpoints on Amazon Bedrock give guaranteed data routing, while Bedrock's global endpoints route dynamically. Both types are offered for Claude Sonnet 4.5 and later models. Claude Models on Google Cloud (Google managed) has three endpoint types to choose from: global, multi-region and regional.